`metadata.pluginRoot` with a bare plugin name isn't accepted by organization sync, the claude.ai feature that distributes plugins from a marketplace repository. On a Team or Enterprise plan, a plugin listed that way in `marketplace.json` is rejected as an unsupported source. Each plugin source must be of type `github`, `url`, or `git-subdir`, or a relative path that starts with `./`. Write the path out instead of the bare name, such as `./plugins/deploy-tools`.